**Organization-level prerequisites for CMEK in Claude**

CMEK (customer-managed encryption keys) with Google Cloud KMS depends on three conditions at the Claude organization level, all met before work in Google Cloud starts:

- CMEK itself is turned on for the organization.
- The Compliance API is on.
- Anthropic has approved the organization for Access Transparency.

Claude Enterprise adds one item of preparation: the admin should know which features turn off or change under CMEK.